Does every request to a Claude Managed Agents session from PHP need special HTTP configuration? No. Sending messages and confirming paused tool calls through `$client->beta->sessions->events->send()` work on the default client, with no `requestOptions` argument. The exception is the call whose response is open-ended, `streamStream()`, which takes a Guzzle client created with `['stream' => true]` as its `transporter`.

```php
// Streaming client: this call only
$stream = $client->beta->sessions->events->streamStream(
    $session->id,
    requestOptions: ['transporter' => new GuzzleHttp\Client(['stream' => true])],
);

// Default client ($events is your list of events)
$client->beta->sessions->events->send($session->id, events: $events);
```